Six speed changes for a job-posting writer on the Claude API could be switched on and off in 64 ways, far more than its developer can pay to test. Three were kept at no cost to quality or money, one was kept but costs money, and two were too close to call, one of them with a favorable estimate.

A measured latency search uses a short fixed list of combinations, meaning sets of changes switched on together:

1. Every change off.
2. Every kept change that isn't a trade on. A trade is a kept change that costs quality or money.
3. That set plus, in turn, each trade and each "can't tell" change still in play.

Here that gives four combinations: all off, the three free changes, those three plus the trade, and those three plus the favorable "can't tell". Changes sized from the logs aren't crossed into combinations.